**Using the OS identity broker instead of the browser**

Organizations whose devices have the OS identity broker can use it for sign-in to a Claude Desktop managed MCP server in place of the default system browser. In the Enterprise Admin Console, set the server's **OAuth** menu to **Bring your own client** and enter the Microsoft Entra **Tenant ID** first, since the option is not shown before that. Then change **Sign-in flow** from **System browser** to **OS identity broker (WAM / Company Portal)**.